Workspace scope and key expiration are the two properties to set on a Developer API key meant for browser development with the Anthropic TypeScript SDK. Scope the key to a single workspace, and pick a workspace that contains no production data. Give the key a short expiration, which is chosen at the moment the key is created. This setup is for developing or debugging in a browser on your own computer; a deployed webpage should reach the Claude API through your back end.